**Scope of `disableSkillShellExecution`**

`disableSkillShellExecution` is the Claude Code setting that turns off inline shell execution in skills and custom commands, apart from bundled skills and skills deployed through managed settings. It can go in any settings file: user (`~/.claude/settings.json`), project (`.claude/settings.json`), local (`.claude/settings.local.json`), or managed. A `true` in managed settings can't be overridden by `false` elsewhere.

```json
{
  "disableSkillShellExecution": true
}
```